Technical writer Owen opened the comment field on a Claude Code permission prompt, typed a note about an edit, pressed `Tab`, then answered, and the note was not sent. The keys inside that field each do something specific.

`Enter` submits the answer with the comment attached, or submits it with no comment when the field is empty. `Tab` only closes the field and does not answer; to send what he typed, Owen has to press `Tab` again before answering. On file prompts such as Edit or Write, `Shift+Tab` closes the field just as `Tab` does.

Version matters for that last key. Before v2.1.235, pressing `Shift+Tab` inside the field selected the option allowing the action for the rest of the session, so Claude Code approved it for the session and discarded the comment.